Mei inherited a setup that lets a nightly report job obtain Claude API tokens without a stored key. The note attached to it names a colleague who left and describes a job that no longer exists. She wants to wipe the note now and write a proper one later.

The setup is a federation rule, and the note is its description. The `description` body parameter of the Claude API's beta Update Federation Rule endpoint (`POST /v1/organizations/federation_rules/{federation_rule_id}`, with an `org:admin` OAuth token) behaves in three ways. A string of up to 2000 characters replaces the description. Omitting the parameter leaves it unchanged. Sending `null` clears it:

```json
{"description": null}
```

A cleared description is stored as an empty string, so Mei's inventory script should test for `""`. Her later edits to other settings can leave `description` out without touching the new text.